**Q: Our gateway uses `gateway_api_format: bedrock`, and the Claude add-in for Excel can't find any models at sign-in. What is it actually checking?**

With `gateway_api_format` set to `bedrock` or `vertex`, the Claude for M365 add-in sends test requests to its built-in models. It fails to find Claude models when none of those built-in models respond, and on a gateway that usually leaves you at the "Enter model name" screen.

Check where the gateway sends traffic. Ask your IT team to confirm that it routes to a region or project with Claude models enabled. This cause differs from the one for the `anthropic` format, where the failure involves the gateway's `GET /v1/models` list or test requests to the models on that list.